A crossword app generates one clue at a time with Claude, and its developer now wants clues for a whole month of puzzles in a single submission. Her first idea is to reuse the `MessageCreateParams` values from the existing Rust code and hand them over as a list.

Submitting many prompts together is the job of the Message Batches API on Claude Platform, but that type is the wrong one for it. In the Anthropic Rust SDK, each request inside a batch takes `BatchCreateRequestParams`, not `MessageCreateParams`. It is imported from `anthropic::types::messages::batches`:

```rust
use anthropic::types::messages::batches::{BatchCreateRequest, BatchCreateRequestParams};

let params = BatchCreateRequestParams::builder()
    .model("claude-opus-5-6")
    .messages([MessageParam::user("Write a crossword clue for OTTER")])
    .max_tokens(16000)
    .build();
```

She then passes `params` to `BatchCreateRequest::builder()` along with a `custom_id` for that clue.